`instructions`, found at `items.resources.memory_store.instructions` in the Anthropic Terraform provider's `anthropic_beta_deployments` data source, is a read-only string of guidance for the agent on how to use a memory store. The guidance is per attachment. Its text is rendered into the memory section of the system prompt, and its length is limited to a maximum of 4096 characters.